**The `caller` field and async tools**

With programmatic tool calling on the Claude Messages API, the `caller` field of a `tool_use` block shows where a call came from. When it names code execution, Claude's code made the call. Such a call can't be async, so answer it with a final result instead of one with `status: "running"`. A late result of a different async call can go in the same message. Below, `toolu_07` came from code and `toolu_01` is an earlier async call:

```json
{
  "role": "user",
  "content": [
    { "type": "tool_result", "tool_use_id": "toolu_07", "content": "3 files changed" },
    { "type": "tool_result", "tool_use_id": "toolu_01", "content": "Job 12: 227 passed, 1 failed: test_login" }
  ]
}
```